**Q: Someone told me a nonprofit cut its own food budget by 40% using Claude. Did I get that right?**

Not quite, because the savings went to a partner agency. A nonprofit quoted on Anthropic's Claude for Nonprofits page said it used Claude to show one of its partner agencies what that agency was paying at retail compared with buying through the nonprofit. By the nonprofit's account, the agency now spends 40% less to feed the same neighbors. The nonprofit also said that Claude helps it find savings it would never have spotted on its own and is making it "a much better steward of every dollar."